**Q: There's a notice in the Create tunnel dialog where I expected an option for automatic credentials. Am I blocked from making this MCP tunnel?**

You can still create it. The Claude Console shows that notice in place of the **Set up programmatic access** toggle when your role cannot manage federation rules. The remaining create steps are identical, and your tunnel stack uses the manual flow: you get the tunnel token, generate and register a CA certificate yourself, and give the stack the token and server certificate as secrets. People whose role can manage federation rules do see the toggle, but it starts off, so they must turn it on deliberately. MCP tunnels on Claude Platform are in research preview.